Priya, a data scientist, has finished a notebook she wants to contribute to Anthropic's claude-cookbooks repository on GitHub. It opens with a problem statement, walks through setup and runs several worked steps, but it stops after the last code cell. She wants to know whether the missing ending breaks a hard rule.

The repository's cookbook-audit skill, a set of instructions for reviewing a Cookbook notebook against a rubric, sorts the four main parts of a notebook into two levels. The Introduction, Prerequisites & Setup, and Main Content are each marked "Required". The Conclusion alone is marked "Recommended". Priya's notebook therefore has all three required parts. If she adds a conclusion, the skill says what it must hold: a recap tied to the learning objectives, a summary of what was accomplished, application guidance and next steps.